**Credential replacement: the closing step of a sandbox stop**

Credential replacement finishes a manual sandbox stop on self-hosted Claude Managed Agents. Revoke and replace each credential that the sandbox could read. One example is the environment key of a worker that polls for work, and code that has the server API key can unpause agents. Event streams opened with a leaked key or worker token can remain open until you restart the servers. A restart erases any server that has no database.